A developer building a bedtime reading app sends Claude the same line on every request: "write a short story about a character who discovers a hidden talent." Some stories fit on one screen and others scroll on and on, and he suspects a bug in his code.

The cause is the prompt. That sentence allows Claude to go in countless directions. The story could be 200 words or 2,000 words, it could have one character or five, and it could focus on comedy or drama. With no guidance, the result is a roll of the dice.

The fix is to write those open choices into the prompt as guidelines: keep the story under 1,000 words, include a clear action that reveals the character's talent, and include at least one supporting character. If tone matters for the app, he can also say whether he wants comedy or drama.